**Questions about what live previews change in Claude Managed Agents**

*When does an agent's text normally arrive?*

A session's event stream delivers assistant text as `agent.message` events. These are buffered, which means that each one is emitted only after the model request behind it has finished. Nothing of the reply is visible while it is being generated.

*What does a live preview add?*

It lets a client display the reply piece by piece during generation. A stream connection that opts in receives two extra event types, `event_start` and `event_delta`, ahead of the buffered event.

*Does an existing integration lose anything by ignoring previews?*

No. The buffered `agent.message` remains the authoritative record in every case. A client that pays no attention to previews still reads a complete and correct stream.

*Why do the two preview event names have no dot in them?*

Managed Agents event types follow a `{domain}.{action}` convention, as in `session.status_idle` or `agent.tool_use`. `event_start` and `event_delta` are the single exception to it.

*Can previews be fetched later from the event history?*

They cannot. Both preview events are stream-only, and `GET /v1/sessions/{id}/events` never returns them.

*Will previewing `agent.thinking` reveal the agent's reasoning?*

It will not. A preview of `agent.thinking` consists of one `event_start`, which signals that thinking has started, and no deltas follow it. The buffered `agent.thinking` event that ends the preview holds no thinking content either. It suits a progress indicator, and there is no text in it to read.